**Limiting a chat listing to certain organizations**

Either an organization UUID or an ID in the `org_...` form can narrow the chat metadata that the Claude API's List chats compliance endpoint returns. A caller who needs those identifiers enumerates them first through `GET /v1/compliance/organizations`. They are then supplied to `GET /v1/compliance/apps/chats` in the array parameter `organization_ids[]`.

```http
GET /v1/compliance/apps/chats?organization_ids[]={organization_uuid}
```